Ingrid leads a team that must move several hundred services to a new logging library. Her plan was to open many terminal tabs, start a Claude Code session in each, and track progress in a spreadsheet.

Dynamic workflows fit a job of this size. Claude Code 2.1.154, released May 28, 2026, introduced them for larger, more complex tasks: the user asked Claude to create a workflow, and Claude orchestrated the work across tens to hundreds of agents in the background. Ingrid did not have to divide the work among tabs herself. A request in her own words was the starting point:

```
Create a workflow that moves every service in this repo to the new logging library.
```

To follow progress she ran `/workflows`, the command that the release added for viewing workflow runs.